**Before I roll out `CLAUDE_CODE_DISABLE_EXPERIMENTAL_BETAS=1`, what exactly do Claude Code requests lose?**

Claude Code drops pre-release capabilities and their paired `anthropic-beta` values, including these:

- Context management, with its `context_management` body field
- Beta tool schema fields such as `strict` and `defer_loading`; the standard `name`, `description`, `input_schema` and `cache_control` tool fields are still sent
- The structured-output field `output_config.format`, on Claude Code v2.1.287 or later
- The `output_config.task_budget` field
- MCP tool search, which means every MCP tool loads upfront

Tool search has an exception: on v2.1.227 or later, an organization can keep it on through managed settings for direct connections and `ANTHROPIC_BASE_URL` gateways, except in sessions with the HIPAA configuration.